Getting ahead of increase requests, and spreading spend more evenly over a Claude Enterprise organization, depends on seeing two things regularly: who is hitting a ceiling and who is using less than they are allowed. Checking both, for members and for groups, on a recurring schedule is the habit of reviewing spend caps on a cadence in both directions.